**A self-hosted Agent Proxy controlled by another account**

Claude Code's self-hosted Agent Proxy should be changeable only by root and by its own account. That covers its program, its settings, and its request hooks. When a different non-root account controls the proxy, two actions are off limits: updating that proxy in place, and giving it a new Agent Proxy key. The alternative is to set up a new proxy on a machine of its own.